"The second card in the third row, the one with the blue heading" is how Priya, a product designer at a travel startup, usually tries to explain which part of a page needs changing. She would rather point at the thing than describe where it sits.

The app preview in Claude Code on desktop lets her do that. The preview shows a running app directly inside the desktop interface, and Anthropic announced it on February 20, 2026. Within the preview, a user can select visual elements and pass feedback directly to Claude to iterate on them. Priya selects the card in the previewed page, gives Claude her feedback about it, and Claude iterates on it.